Threads in a delivery-fleet maintenance assistant stay open for days, while the team ships new builds every afternoon. Next week's build will point the assistant's consultations at a different model, and the lead asks how to roll that out without breaking open threads.

For the Claude API advisor tool (beta `advisor-tool-2026-03-01`), the recommended pattern is to set `caching` once and to change or remove the advisor only in new conversations. Removing the tool, or changing its `model` or `caching`, counts as an edit to `tools`, and that edit invalidates the thinking blocks already in the history. Where the history-editing check is enforced (every account on Claude Opus 5.6, Claude Sonnet 5.6, Claude Fable 5.2 and Claude Mythos 5.2), the request returns a 400 unless `thinking.block_binding.prefix_mismatch_behavior` is `"drop_block"` (beta `thinking-binding-controls-2026-08-01`) from then on.

The team saves the advisor definition with each thread and applies the new one only to fresh threads.